**The smallest console preview for a thread stream**

For quick debugging of a subagent in Claude Managed Agents (beta), a Python script with previews enabled can skip snapshots and helpers. It writes each fragment to the console with `end=""` so the pieces join up. Since fragments can stop early under load, it then outputs the finished reply from the buffered event, keeping only blocks of type `"text"`. Two event types drive this, `event_delta` and `agent.message`:

```python
if event.type == "event_delta":
    print(event.delta.content.text, end="")
elif event.type == "agent.message":
    for block in event.content:
        if block.type == "text":
            print(block.text, end="")
```